**Q: I think the Zoom Video SDK on Linux can give me each participant's audio separately, not only the whole session mixed together. Is that correct?**

That is correct. The Zoom plugin's Linux Video SDK session-join example, in anthropics/knowledge-work-plugins, has two raw audio callbacks in its `BotDelegate` class. `onMixedAudioRawDataReceived` delivers mixed audio from all participants and takes only an `AudioRawData*`. `onOneWayAudioRawDataReceived` delivers per-user audio and adds an `IZoomVideoSDKUser*` identifying the user the audio came from.

```cpp
virtual void onMixedAudioRawDataReceived(AudioRawData* data_) override;
virtual void onOneWayAudioRawDataReceived(AudioRawData* data_,
                                         IZoomVideoSDKUser* pUser) override;
```

The example labels raw audio as optional, and the bodies of both handlers contain only comments.